A freelance developer building a Model Context Protocol (MCP) client has been checking choice-list schemas by eye, and he wonders whether the published examples were ever run through a real tool.

MCP proposal SEP-1330 (created 2025-08-11, now Final) reported that they were. Its authors used stored validations in the JSON Schema Validator at https://www.jsonschemavalidator.net/ and checked two layers. First, they validated all of the proposal's example instance schemas, such as its color pickers, against the proposed `EnumSchema` meta-schema, which is a schema describing what an enum schema may look like. Second, they ran valid and invalid values against those example schemas.

He can copy the method: test his schema against the meta-schema, then test good and bad answers against his schema. Because SEP-1330 is a historical record of the accepted design, the definitions he tests against should come from the current MCP specification.